**Cloud credentials on Docker Compose and Kubernetes**

A cloud provider's credential reaches a self-hosted Claude Managed Agents server differently depending on the install. On Docker Compose, you pass each variable and file to the server. On Kubernetes, the server chart passes no AWS, Google Cloud, or Azure variables, so the server relies on your cloud's workload identity, which you set up through an annotated service account.